An Anthropic organization, two enabled services and a Marketplace subscription make up the checklist for a team that is starting to call Anthropic's Claude API through a Google Cloud project. These items are separate from installing an SDK client. Together they form the first-time setup for Claude Models on Google Cloud (Anthropic managed), the offering that Anthropic operates, as distinct from Google-operated Vertex AI.